A project in claude.ai's new projects experience may resist deletion because of what its sessions are or how many it has. One thread connected to the owner's computer is enough, since that thread's session blocks the removal. A count above 5,000 sessions can have the same effect. Either situation surfaces as 409 Conflict from Delete project, an endpoint of the Compliance API that only Claude Enterprise organizations can use.